The `ant` CLI and the `anthropics/anthropic` Terraform provider are two of Anthropic's four kinds of official Claude API tooling, next to the client SDKs and the framework libraries and integrations. The `ant` command-line tool is meant for shell scripting and for interactive use. The Terraform provider handles declarative management of Claude Platform resources, such as workspaces and agents, as code.